**Worked example: file-based plugin suggestions in Claude Code**

An organization keeps two plugins in its marketplace and wants Claude Code to suggest each one based on the files in play. Suggestions are driven by a `relevance` block in each plugin's `marketplace.json` entry.

The first plugin supports Terraform and should be suggested when Claude reads a `.tf` file or runs `terraform`:

```json
"relevance": {
  "topic": "Terraform",
  "signals": {
    "cli": ["terraform"],
    "filesRead": ["**/*.tf"]
  }
}
```

`filesRead` compares its glob patterns with the paths of files Claude has read this session. Matching ignores case and is forward-slash normalized, so reading `infra/Main.TF` satisfies `**/*.tf`. The array can hold 10 patterns of 256 characters each.

The second plugin matters only to projects that depend on the organization's npm package, written here as `<SDK_PACKAGE>`. A path pattern can't detect a dependency, so the operator uses `manifestDeps`, which matches dependencies declared in package manifests Claude has read this session:

```json
"relevance": {
  "signals": {
    "manifestDeps": [
      {
        "file": "[/\\\\]package\\.json$",
        "pattern": "\"<SDK_PACKAGE>\"\\s*:"
      }
    ]
  }
}
```

Both `file` and `pattern` are regular expressions: the first is matched against the manifest's path and the second against its contents. Up to 10 entries are allowed, and each value can be at most 256 characters. A manifest larger than 512 KB is skipped.

Now consider a session in which Claude writes a new `main.tf` and edits `package.json` to add the package. Both plugins can match, because `filesRead` and `manifestDeps` also cover files Claude has written or edited this session. The project's auto-loaded `CLAUDE.md` memory files are matched as well.